**So my Zoom Windows SDK app is stuck, but the SDK isn't reporting any errors at all. Could a missing message loop really fail that quietly?**

It could, and silence from the SDK fits the pattern. The Zoom plugin's Windows message loop guide lists four signs that an app lacks a message loop, the code that retrieves and dispatches Windows messages: callbacks never fire, timeouts occur after 10 to 30 seconds, the SDK produces no error messages, and debug output shows "waiting..." while nothing happens. If your app matches those signs, check whether it calls `PeekMessage()` or `GetMessage()` while it waits for SDK callbacks.